`request completed`, logged by a Claude Enterprise MCP tunnel proxy together with status 421 or a redirect status, reports what the MCP server itself sent back. The proxy hands the server's response on without changing it. That leaves two places to make a correction: the MCP server's settings and the connector URL. A 421 is fixed in the server's allowed hosts, while a 301, 302, 307, or 308 is fixed by putting the final path in the connector URL.